# Similar-Sounding Official Claude Code Plugins Compared

Several official Claude Code plugins cover neighboring ground. The descriptions below come from the plugins reference of the claude-automation-recommender skill, part of the claude-code-setup plugin in anthropics/claude-plugins-official.

**pr-review-toolkit and code-review.** Both review code. pr-review-toolkit is meant for pull request (PR) review workflows and supplies specialized review agents for code, tests and types. code-review is meant for automated code review, and its key feature is multi-agent review with confidence scoring. When a project has a PR-based workflow, the skill recommends pr-review-toolkit.

**code-simplifier and feature-dev.** These two differ in the kind of work they support. code-simplifier is a refactoring plugin: it simplifies code while preserving functionality. feature-dev is for feature development and offers an end-to-end feature workflow with agents.

**explanatory-output-style and learning-output-style.** Both serve people who are learning. explanatory-output-style offers educational insights about code choices. learning-output-style is built for interactive learning and requests contributions at decision points. For the signal "Learning/onboarding", the skill names explanatory-output-style.

**security-guidance beside the review plugins.** The reference files security-guidance under Learning & Guidance, next to the two output styles, while the review plugins sit under Development & Code Quality. Its purpose is security awareness, and it warns about security issues when editing. The skill recommends it for security-sensitive code.

| Need | Plugin the skill recommends |
|---|---|
| PR-based workflow | pr-review-toolkit |
| Learning or onboarding | explanatory-output-style |
| Security-sensitive code | security-guidance |